A wine shop's pairing assistant sends its full cellar list with every question, and the developer wants that list reused between calls. Curious how this works, she asks whether a copy gets saved to disk somewhere.

Prompt caching on `/v1/messages`, enabled with `cache_control`, reuses the list without storing it at rest. The feature is eligible for zero data retention (ZDR) in both automatic and explicit forms, with restrictions applying to Covered Models. Prompts and Claude's outputs are not stored, unless a model's own data retention requirements apply or storage is needed to comply with law or combat misuse.

What exists between calls is KV (key-value) cache representations and cryptographic hashes, held in memory only for the cache TTL (its lifetime). The minimum lifetime is 5 minutes as standard or 1 hour extended, after which entries are promptly, though not immediately, deleted.